A contract-summarizing tool on the Claude API fails its quality floor at low effort. The developer raises effort one notch, sees a slightly better score, and prepares to keep climbing.

One check comes first: did realized thinking tokens change between the two runs? In a model × effort walk, each model is a row and each step right is a higher effort level. A rightward step earns credit only when the effort dial is shown to be alive, since a small score gain from a single run may be sampling noise.

If thinking tokens did not change, the dial is dead for that model family. Cells further to the right are then the same cell at a higher price. The developer should treat that model's row as exhausted and spend no more eval runs on its higher effort settings.